**Test plan for a Python job built on the Spend Limits API**

The job under test prints each Claude Enterprise member's monthly spend against the effective spend limit, meaning the limit that applies after overrides and inheritance are resolved. It uses the Python SDK's beta namespace, `client.beta.organization.spend_limits`, with the Enterprise Admin API key supplied in `ANTHROPIC_API_KEY`.

```python
client = anthropic.Anthropic()

for effective_limit in client.beta.organization.spend_limits.effective.list(limit=20):
    scope = effective_limit.scope
    if scope.type == "user":
        amount = effective_limit.amount or "unlimited"
        print(f"{scope.user_id}: {effective_limit.period_to_date_spend} of {amount}")
```

**Case 1: more members than one page.** Use an organization with more than 20 members. Expect output that continues past the twentieth line. The SDK fetches additional pages during iteration, so `limit=20` is a page size and not a maximum. The `ant` CLI, under `ant beta:organization:spend-limits`, pages in the same way.

**Case 2: no numeric limit.** Supply a row whose `amount` is null. In an effective row null means unlimited, so expect the word "unlimited".

**Case 3: unfamiliar scope type.** Supply a row whose scope type is none of `user`, `seat_tier`, `rbac_group` or `organization`. Scope types are an open set, and the job must carry on without raising an error. The `if` check passes this case because it skips anything that it does not match. Any later lookup table of scope types needs a fallback branch.

**Case 4: headers.** Confirm that the job sets no `anthropic-version` header itself. The SDK sends it, as the CLI does.

**Porting note.** The same paging, header and open-set expectations hold for a TypeScript version using `client.beta.organization.spendLimits`, and for a Go or C# version using `client.Beta.Organization.SpendLimits`.